Mode 2 is the default mode of the renewal-tracker skill in the commercial-legal plugin of Anthropic's claude-for-legal repository. It shows which contract deadlines are coming up in the next 90 days and sorts them into three urgency bands: red for 0–13 days, orange for 14–44 days and yellow for 45–89 days. The bands are half-open intervals, so each deadline lands in exactly one. Days 14, 45 and 90 are boundaries, and each belongs to a single band, not two.